**Self-test: request settings for Claude Opus 5 on the Claude API**

Cover the answers and work through the questions in order. All of them concern Claude Opus 5 (`claude-opus-5`), released on July 24, 2026.

1. *A request to Claude Opus 5 never mentions thinking. Is thinking on or off?*
On. Claude Opus 5 launched with thinking enabled by default.

2. *Which control did Anthropic name as the primary way to steer Claude Opus 5?*
Effort. The model accepts `low`, `medium`, `high`, `xhigh` and `max`, and the top level is intended for capability-critical work.

3. *A request carried over from Claude Opus 4.8 pairs effort `xhigh` with the setting below. What does Claude Opus 5 return?*

```
thinking: {"type": "disabled"}
```

A 400 error. Effort `max` produces the same result. Disabling thinking is permitted only at `high` or below, a breaking change from Claude Opus 4.8.

4. *How do you raise Claude Opus 5's context window above its default?*
You cannot, because 1M tokens is both the default and the ceiling. Output is limited separately, to 128k tokens.

5. *You want refused requests handled by other models but do not want to pick them yourself. What arrived on launch day to help?*
The `fallbacks` parameter gained a `"default"` mode, which applies Anthropic's recommended fallback models according to the refusal category. Server-side fallback was in beta at that date, and `"default"` required the `server-side-fallback-2026-07-01` beta header.

6. *Which research preview added Claude Opus 5 shortly after launch?*
Dreams, on August 1, 2026.